**Q: I assume I have to set up event tags in Contentsquare first, and that it only analyzes actions from the point I tagged them. Is that how it works with the Claude plugin?**

Not according to Contentsquare's listing in the Claude marketplace, which makes the opposite claim. It states that Contentsquare "automatically captures every user action and analyzes it retroactively, no tagging needed." That sentence contains three claims: capture of user actions is automatic, it covers every user action, and analysis happens retroactively, meaning it looks back at actions that have already been captured. The listing says tagging isn't required for any of this. With the Contentsquare plugin added, you ask Claude natural language questions about those analytics.